`better` is an optional field on a `Metric`, the grading criterion object in the hillclimb/v2 `state.json` schema. It accepts `"higher"` or `"lower"` and defaults to `"higher"`. The renderer that produces the eval's `report.html` relies on this value when it colours deltas, the score differences shown in the report.

```ts
better?: "higher" | "lower"   // default "higher"
```